A project has to be able to give a role to Anthropic's verifier service account when you link it from Google Cloud in the Verification Portal for Claude Platform. If that grant is refused, ask the admins of your Google Cloud organization to permit it for the account named in the command, then execute the command once more. Policies that accept only whole organizations need an ID, which you request from the Anthropic account team. The refusal reads “do not belong to a permitted customer” or “not in permitted organization”.